Luis has a slow lookup script that finishes fine as a Claude Code `PostToolUse` hook. Attached to `UserPromptSubmit`, the same 45-second script times out.

Default timeouts depend on the hook's type and event. For `command`, `http` and `mcp_tool` hooks the default is 10 minutes. Claude Code lowers it to 30 seconds for `UserPromptSubmit`, `Interrupt`, `PreModelSwitch` and `PostModelSwitch` hooks, and to 10 seconds for `MessageDisplay`. His script fits within 10 minutes but not within 30 seconds.

The per-hook `timeout` field, given in seconds, overrides the default:

```json
{
  "hooks": {
    "UserPromptSubmit": [
      {
        "hooks": [
          {
            "type": "command",
            "command": "\"$CLAUDE_PROJECT_DIR\"/.claude/hooks/lookup.sh",
            "timeout": 60
          }
        ]
      }
    ]
  }
}
```

With this entry, Luis's script gets 60 seconds.